Austin Lau of Anthropic advises delegating to Claude Cowork the tasks whose output the user already knows well. His test is being able to tell in 15 seconds whether a result is right, wrong or 70% there. He places the thinking at the start, in deciding what is wanted, and at the end, in deciding if it is right. Everything in between gets handed off: extracting, compiling, reconciling and reformatting.